Notion and Figma are both included as MCP connections, or links to outside tools, in Anthropic's product-management plugin. Notion fills the knowledge base category, and the plugin's README says that it is there for existing specs, research, and meeting notes. Figma fills the design category, where its stated purpose is design context and handoff. The plugin is one of those in Anthropic's knowledge-work-plugins repository.